**`bedrock_mantle::ClientBuilder::from_env()` and its one exception (Rust)**

`anthropic::platforms::bedrock_mantle::ClientBuilder::from_env()` begins an Amazon Bedrock client in the Claude API Rust SDK, finding default AWS credentials. It is used once the crate has the `bedrock` Cargo feature:

```bash
cargo add anthropic --features bedrock
```

```rust
let client = anthropic::platforms::bedrock_mantle::ClientBuilder::from_env().region("us-east-1").build()?;
```

This module doesn't cover every model. Those offered on `bedrock-runtime` only, Claude Opus 5.6 among them, require the `bedrock` module in its place.